**`thinking` and `redacted_thinking` blocks can't be cleaned in place**

`thinking` and `redacted_thinking` blocks from the Claude API have contents you can neither read nor edit, and any of them can repeat a secret, personal data, or injected text. On models with preserved thinking, removing such text therefore means deleting each of these blocks that comes after its first appearance. Text that sat in `system` or `tools` precedes all of them, so none survive. Sending `"drop_block"` doesn't do the job, since your stored history would still hold the blocks. The conversation continues without the deleted reasoning.